**My agent only refactors files in a repo. What should the web settings be?**

*It never looks anything up online. Rust `anthropic` crate, Claude Managed Agents beta.*

For a job like that, disable both web tools. Web fetch and web search each have their own config type, so the toolset needs two `.add_config(...)` calls:

```rust
let toolset = BetaManagedAgentsAgentToolset20260401Params::new()
    .add_config(BetaManagedAgentsWebFetchToolConfigParams::new().enabled(false))
    .add_config(BetaManagedAgentsWebSearchToolConfigParams::new().enabled(false));
```

`BetaManagedAgentsWebFetchToolConfigParams` covers web fetch and `BetaManagedAgentsWebSearchToolConfigParams` covers web search; both are imported from `anthropic::types::beta::agents`. Attach the toolset to the agent's params with `.add_tool(toolset)`. Turn either tool on only for an agent whose job actually needs the web.